**Why a tool entry can have no `_meta`**

A `tools` entry in the TypeScript Agent SDK's `McpServerStatus` (Agent SDK v0.3.280 or later) lacks `_meta` entirely when Claude Code has no `ui` member and no top-level URI string left to forward, so code should treat the member as optional. The top-level URI is discarded if it isn't a string, doesn't begin with `ui://`, or exceeds 4,096 characters. That key is `ui/resourceUri`, an older form of `ui.resourceUri`.

```typescript
function legacyUri(meta?: Record<string, unknown>) {
  return meta?.["ui/resourceUri"];
}
```